If a principal on Claude Platform on AWS can read batch results, session conversation history, memory store contents, skill contents and file contents in every workspace, a managed IAM policy may be the reason. Three of them open every API resource to reading, with resources under Safety Cases as the exception. The remedy is to swap in a custom policy naming just the required actions. The broad access comes from the `Get*` and `List*` wildcards in `AnthropicLimitedAccess`, `AnthropicInferenceAccess` and `AnthropicReadOnlyAccess`.